The dcf-model skill's troubleshooting guide in anthropics/financial-services covers the case where a discounted cash flow (DCF) model's consolidation column does not update when scenarios are switched. It says to verify that the case selector cell, which picks the scenario, contains 1, 2, or 3. It also says to check that the INDEX/OFFSET formulas reference the correct row range and selector cell, and to ensure that absolute references such as `$B$6` are used for the selector.